An airport's wayfinding kiosk answers travellers through the Claude API, and the contract says "two seconds". The developer can already picture the argument: a setup comes in under two seconds on Monday's run and slightly over on Tuesday's, and each side quotes the run it prefers.

A measured latency search, which weighs many latency changes on an eval, removes the ambiguity ahead of time. Its first decision rule fixes the wait and the percentile, and where a target exists it also states what "meets the target" means. One example definition is that the point estimate is under the target in every pass, a pass being a set of configurations run interleaved over the same tasks with the current setup among them. Under that wording, the setup that slipped over on Tuesday does not meet the target. The definition enters the report file before the first comparison.